**Q: My MCP tool in Ruby needs to give the model something readable, but my app also wants proper JSON. Do I have to pick one?**

You can return both in one response. In the Model Context Protocol (MCP) Ruby SDK, a tool's result is an `MCP::Tool::Response`, which carries the data in two forms:

```ruby
MCP::Tool::Response.new(
  [{ type: "text", text: text }],
  structured_content: { alerts: alerts }
)
```

The first argument is `content`, and it holds text for the model to read. The `structured_content` argument holds the same data as JSON, for applications to use directly. That JSON has to match the output schema that the tool declares. In this weather-alerts example, the schema describes an object with an `alerts` list, so the structured value has that shape.